A `prompt.md` or `case.yaml` file is a valid target for `claude plugin eval`, the Claude Code command (v2.1.269 or later) that tests plugins against eval cases. Given one of these files, the command runs only the case that file belongs to, and it loads the plugin that encloses the file.

```bash
claude plugin eval path/to/case.yaml
```

Here `path/to/` stands for the location of the case inside your plugin.